**The Add admin section and the Grant admin button**

The **Add admin** section on the Admins page of the Claude for Government tenant admin portal is where new tenant administrators are added. Start typing a name or email address, select the person from the results, click **Grant admin**, and confirm. The search includes everyone in the tenant who has an active account, regardless of the role they hold.